Chained `.replace()` calls fill the meta-prompt, the prompt requesting a test case from Claude, in the Claude Cookbook's Python notebook on synthetic test data. `construct_variables_names` joins the variable names with newlines, `construct_variables_block` builds the tagged output skeleton, and `construct_example_block` turns a dictionary of values into an XML example. The `{{EXAMPLES}}` replacement occurs only in the with-examples version.

```python
examples_block = "\n".join([construct_example_block(example) for example in examples])
return (
    synth_test_data_prompt_template_with_example.replace(
        "{{PROMPT_TEMPLATE}}", prompt_template
    )
    .replace("{{CONSTRUCT_VARIABLES_NAMES}}", construct_variables_names(prompt_template))
    .replace("{{CONSTRUCT_VARIABLES_BLOCK}}", construct_variables_block(prompt_template))
    .replace("{{EXAMPLES}}", examples_block)
)
```